A recipe website wants a Java job that sends each user-submitted recipe to Claude and stores a tidy summary. The developer has started sketching home-made classes for the request, the model name, the reply and the reason the reply ended, because he does not know where ready-made ones live.

The Anthropic Java SDK already defines these. Non-beta request and response types are in one package, `com.anthropic.models.messages`. It contains `MessageCreateParams`, `Model`, `Message`, `StopReason` and the family of classes whose names begin with `StructuredMessage`.

```java
import com.anthropic.models.messages.MessageCreateParams;
import com.anthropic.models.messages.Model;
import com.anthropic.models.messages.Message;
import com.anthropic.models.messages.StopReason;
```

These imports go with `client.messages()`, the non-beta path, which is the path his plain summary job calls. Code that calls `client.beta().messages()` takes its types from `com.anthropic.models.beta.messages` instead.